A grant writer at a land conservancy has a report due to a funder, and the executive director wants a board update soon after. He assumes that help with either would mean obtaining something new.

Anthropic's page for the webinar "Claude for Nonprofits: A Staff Guide to Making Claude Useful on Day One" says the Claude for Nonprofits skills are already in staff members' accounts. According to the page, these skills take the piece that's due from plan to a checked draft in the organization's voice. The session demonstrates the process on a GivingTuesday appeal. Although that example is a fundraising piece, the page says the same pattern applies to a grant report or a board update. He can watch the on-demand session, follow the appeal from plan to draft, and repeat the steps for his two documents.